A small team builds a library catalog helper on Claude Sonnet 5.5. They want short notes between catalog searches for their interface, and they would rather not manage a beta header.

Claude Sonnet 5.5 offers a setting for this: thinking `type: "between_tools"`. With it, every `thinking` block that has text is a progress update, a short note that Claude writes before a tool call. No beta header is required, and the response has no reasoning blocks.

The other way to get the same rule is thinking `display: "updates"`, which works on the models that support progress updates but needs the `thinking-display-updates-2026-08-18` beta. For the catalog helper, `"between_tools"` means the code can display any `thinking` block with text as a status line. An update block can still be empty, and the helper should show nothing for it.